**I have a rough idea for an agent but no spec yet. If I run Anthropic's launch-your-agent skill in Claude Code, what does it actually do with my idea?**

The skill starts by interviewing you about what you want to build on Claude Managed Agents. From your answers it scopes a v0, a first version, and launches it in your own account. It then grades that agent against your own definition of done and iterates. When the agent should run on a clock, launch-your-agent puts it on a scheduled deployment. Anything bigger than the v0 is written out as an explicit v1/v2 plan, so the larger parts of your idea are recorded as later versions.